**Q: I'm new to user research and keep hearing about "affinity mapping." How does the synthesize-research skill in Anthropic's product-management plugin have you do it?**

The synthesize-research skill, which lives in the GitHub repository anthropics/knowledge-work-plugins, presents affinity mapping as a collaborative method for grouping research observations. It lays out five steps. First, capture every distinct observation, quote or data point as its own note. Second, cluster the notes that are related, going by similarity. Third, label each cluster with a descriptive name that captures the common thread. Fourth, organize the clusters into higher-level groups if patterns emerge. Fifth, identify themes, which the clusters and the relationships between them reveal.